**Q: I heard batch jobs can return 300k tokens. Can I use that with Claude Mythos 5?**

Claude Mythos 5 isn't on the list of models for that beta. The feature applies to the Message Batches API, where the `output-300k-2026-03-24` beta header allows up to 300k output tokens on these models:

- Claude Opus 5.5, Claude Opus 5, Claude Opus 4.8, Claude Opus 4.7 and Claude Opus 4.6
- Claude Sonnet 5.5, Claude Sonnet 5 and Claude Sonnet 4.6
- Claude Haiku 5.5

The published maximum output for Claude Mythos 5 is 128K tokens, which is the synchronous Messages API limit. For a single response longer than that, choose one of the listed models, submit the request as a batch and include the beta header.